Weeks into running a greenhouse-monitoring assistant, its developer notices a sensor gateway password inside a tool description. He removes it, plans to send `"drop_block"` so Claude API requests keep working, and considers the job done.

More is needed on a model with preserved thinking, such as Claude Opus 5.5. After a secret, personal data, or injected text is removed, every `thinking` and `redacted_thinking` block following the first place it appeared must be deleted. Any of them can repeat the text, and their contents can't be read or edited. Since this password was in `tools`, all of the blocks go; the same holds for text that was in `system`.

Sending `"drop_block"` falls short because those blocks remain in the app's stored history. Once they are deleted, the conversation continues without that reasoning.